**`add_response` comes before the skip decision**

`add_response` stores Claude's response in `messages` in the sample Python async tool loop for the Claude Messages API. When you add progress updates (new output from a running call), decide whether to skip one only after `add_response`. While the loop holds a wait call, leaving it unanswered, the response isn't stored yet, so this dictionary still has the results from before that response:

```python
last_results: dict[str, ToolResultBlockParam] = {}  # by tool_use id
```

When an update is skipped, keep its output and send no request.